The `narrative` field inside the `summary` object of a hillclimb `state.json` (the state file behind Claude Platform's hillclimb eval reports) carries a running executive summary. The model authors it, in markdown. It does not stay fixed: after every round it is rewritten, and it is finalized as a 4-part summary. Like the other fields of `summary`, it is optional.